Any agent tool that changes something goes behind the harness's approval step. To settle which tools this applies to, each tool's specification answers one question with yes or no, and a yes sends the tool behind approval. The rule is part of Anthropic's single-agent-loop-kit, an unmaintained reference implementation on GitHub for moving toward one agent loop, and it sits in the "Changes something?" field of the tool spec template, `skill/templates/tool_spec.md`.